**Q: I'm new to application security. What is Claude Security, and what does it do with my code?**

Claude Security is Anthropic's product for finding and fixing vulnerabilities. Anthropic says it reasons about code like a security researcher, in three steps: it scans for vulnerabilities, validates the findings, and proposes targeted patches. The illustration on Anthropic's cybersecurity solutions page shows a scan of 247 files that analyzes auth flows, input validation and file handling, then filters by severity. It reports four findings, among them a shell command injection via a webhook payload and a path traversal in an export file download endpoint, each with a file path and line number. Twelve lower-severity findings are filtered out in that example.